**Q: As far as I know, `/loop` in a Code session dies after a week, so I don't need to police it. Still true for our third-party Claude Desktop deployment?**

That limit is out of date. For third-party (3P) deployments, Claude Desktop v6.28899.6 (2026-11-20) changed new recurring tasks in a Code session, such as `/loop`, to run for up to 30 days instead of 7. The release also noted that on an SSH host these tasks could keep using your organization's provider with the app closed, so quitting Claude Desktop doesn't necessarily end the usage.

To shut them off, set `scheduledTasksEnabled` to `false`. That turns off all scheduled tasks, not just `/loop`, and takes effect from each session's next start.